**Q: Is it right that Classmethod is marked as a reseller in the Claude partner directory, on top of having a tier?**

Yes. Classmethod's entry on the Claude marketplace's Service partners page carries two labels: Preferred, which is one of the directory's three tiers (Global Premier, Preferred and Select), and Reseller. The listing describes Classmethod as a Japanese cloud integrator with expertise in AWS, big data, mobile and AI. The services it names are consulting, design and development. The Service partners page as a whole lists certified experts that organizations can bring in to roll out Claude.